After an upgrade to the Claude API Python SDK v2 or TypeScript SDK v1, a client with no credential in code may switch from its active on-disk profile to workload identity federation. The order changed: federation variables are now consulted first. Previously the active profile led in TypeScript v0, and in Python v1 whenever an `active_config` file was present or `ANTHROPIC_CONFIG_DIR` had a value. To stay on the profile, name it in the `ANTHROPIC_PROFILE` environment variable, which comes before the federation variables.